**A 300-line reference file that Claude only skims**

Suppose an Agent Skill bundles a 300-line reference document and Claude previews just the first part. Without help, Claude has no way to see what the later part covers. If the document opens by listing its sections, even a partial read exposes everything available, and Claude can decide to load the whole file or go straight to the part it needs. For this reason Anthropic advises Skill authors to start any reference file over 100 lines with a table of contents.